While debugging a sequencing pipeline, a bioinformatician keeps trying to judge whether the whole analysis is worth continuing. He ends most days having neither fixed the bug nor answered the larger question.

The Decision Tree Navigation skill in Anthropic's bio-research plugin explains why: these two kinds of work cannot be done simultaneously. Its core principle is "Learn the altitude dance," which means moving back and forth frequently between two levels. Level 1 is full immersion in experimental details or coding. Level 2 is stepping back, clearing your head and evaluating as if someone else did the work.

Because the levels exclude each other, the skill calls for alternating between them deliberately. The bioinformatician would give the bug his full attention, then stop, clear his head, and assess the analysis as though a colleague had written it.